A platform engineer at a logistics company keeps most of the firm's infrastructure in code. She wants the settings that control Claude in the company's Slack to live there too, reviewed like any other change.

The Anthropic Terraform provider has a resource for this, `anthropic_beta_claude_tag_slack_workspace`. It represents a Slack workspace that the organization has connected, either itself or through its Slack Enterprise Grid. The resource describes that workspace with the settings it stores or, with `include_inherited`, the settings that apply in it.

To get the provider, her configuration uses `source = "anthropics/anthropic"`, the only official source address, and `terraform init` installs it from the Terraform Registry. The provider is in public beta, and Anthropic warns that breaking changes may require updates to her configuration.